A company that runs Claude Enterprise as more than one organization will find that a project, conversation, artifact, or custom skill made on one side is unreachable from the other, and that organization settings applied on one side do not carry over. The cause is the organization boundary, which encloses each set of members, groups, settings, and data. For very large deployments, parts of that wall can be softened by linking organizations in a parent/child structure.